A finance director, Amara, owns her firm's Claude Team organization. She wants the code Claude runs kept off the internet but fears her staff would lose their Excel models and slide decks.

They would keep them. In **Organization settings > Capabilities**, Team and Enterprise owners can toggle **Allow network egress** off for code execution and file creation. Claude then operates with pre-installed packages only, and code in the sandbox, the isolated container where it runs, has no internet access. Claude can still build Excel models, create presentations and analyze data.

One limit matters for Amara's decision. The toggle governs code in the sandbox only. Connectors and artifacts can still send data out when it is off.